# Questions and answers: container images in the MCP Registry

The MCP Registry, currently in preview, lists Model Context Protocol (MCP) servers, each described by a `server.json` file. These answers cover servers shipped as Docker/OCI images.

**Which `registryType` does a Docker image use?**
The value is `oci`. The image goes in the `packages` array as an entry like this one:

```json
{
  "registryType": "oci",
  "identifier": "docker.io/yourusername/kubernetes-manager-mcp:1.0.0",
  "transport": {
    "type": "stdio"
  }
}
```

**Must the image be on Docker Hub?**
No. Docker Hub (`docker.io`) is one of six registries currently supported. The other five are Quay.io at `quay.io`, GitHub Container Registry at `ghcr.io`, Microsoft Container Registry at `mcr.microsoft.com`, Azure Container Registry at `*.azurecr.io`, and Google Artifact Registry.

**Which Google Artifact Registry hostnames count?**
Any domain matching `*.pkg.dev` is accepted.

**How is the identifier written?**
It names four parts in the form `registry/namespace/repository:tag`. The same application could be `docker.io/user/app:1.0.0` on Docker Hub or `ghcr.io/user/app:1.0.0` on GitHub Container Registry. An organization on Quay.io might use `quay.io/myorg/my-mcp-server:1.0.0`.

**Can a digest be used?**
Yes, the tag part may be specified as a digest.

**Is the identifier the same as the server name?**
They are different values. The identifier locates the image, while the server name is the `name` field of `server.json`, such as `io.github.username/kubernetes-manager-mcp`.